**What Claude reads when a value can't reach or leave a mod's hook**

A Claude Code mod can have a hook that checks an action, for example on the `tool.call` event. If Claude Code fails to copy a value into that hook or back out of it, the failure is logged as `call refused` or `result withheld`, and Claude itself receives text about it. That text can include either of these phrases:

```
could not be given to a hook that checks it
a hook that checks this result could not hand back its answer
```